**`agent_id` path parameter of Get Agent**

`agent_id` is the only path parameter of Get Agent, the beta Managed Agents endpoint of the Claude API called as `GET /v1/agents/{agent_id}`. Its type is string, and it holds the unique identifier of the agent to retrieve. An agent ID looks like `agent_011CZkYpogX7uDKUyvBTophP`, which gives this request path:

```
GET /v1/agents/agent_011CZkYpogX7uDKUyvBTophP
```